The enrollment calculation has crashed partway through a startup founder's protocol draft, and she asks whether the draft can still carry an enrollment number.

It can, with a warning. If the sample size script fails, the clinical-trial-protocol skill in Anthropic's life-sciences repository tells Claude to use a pattern-based approach. Claude looks at the similar trials found in the skill's Step 1 research and uses their enrollment numbers.

Claude must also add a prominent disclaimer: "Sample size calculation could not be performed. Enrollment target based on similar trials: [NCT numbers]. Requires biostatistician review and validation." The placeholder is filled with the NCT numbers that identify those trials. The founder's figure therefore comes from other trials' enrollment and not from a power calculation, and a biostatistician needs to review and validate it.